Up to 24 hours can pass before a Claude API Message Batch finishes. A Ruby script that submits a batch may exit well before then, and whatever checks on the batch later has to identify it. The value to save is `batch.id`, taken from the return value of the Ruby SDK's `client.messages.batches.create`.

```ruby
File.write("batch_id.txt", batch.id)

# later
saved_id = File.read("batch_id.txt")
client.messages.batches.retrieve(saved_id).processing_status
```